**Laying out the part that answers immediately**

Marcus, a solutions architect at an events agency, is sketching a service where a staff member clicks "schedule" and must see the new Zoom call's details on the spot. He needs to decide which components sit behind that click.

The reference architecture in the partner-built Zoom plugin's guide "Automatic Skill Chaining: REST API + Webhooks" describes this synchronous path. A client or API caller sends its request to an Orchestrator API, the service that coordinates the work. The orchestrator relies on three parts: an OAuth token manager, a REST API worker that creates and updates meetings, and persistence that holds meeting state and idempotency keys. It then returns an immediate REST result to the caller. Events that Zoom reports later are not on this path; the architecture sends them through a separate Zoom event pipeline.